**Response of Remove Federation Rule Workspace**

On success, the Claude API's Remove Federation Rule Workspace endpoint returns HTTP 200 and an object with three fields. `type` is `"federation_rule_workspace_deleted"`, `federation_rule_id` is the tagged ID of the workload identity federation rule, and `workspace_id` is the tagged ID of the workspace named in the delete request.

```json
{
  "federation_rule_id": "federation_rule_id",
  "type": "federation_rule_workspace_deleted",
  "workspace_id": "workspace_id"
}
```